A laptop bag goes missing at an airport. It belongs to the operations lead of a ticket-resale marketplace, who was signed in as an organization Owner and also kept an API key in a local file. The team asks what to do first.

The company uses a research preview MCP tunnel in Claude Enterprise whose page says "Use connect tokens for this tunnel." With that banner, or with a **Beta token** on the page, possible exposure of a Tunnels API key, cluster, host, or Owner's account starts with one action. An Owner opens the **Tunnels** page in claude.ai, selects **Manage keys** under **Tunnels API**, and revokes each active key.

The applicable cases then follow in order. The cluster, host, or Owner's account case comes first and leads to the compromised-tunnel procedure. The key case comes second and treats each tunnel's Beta token as exposed. The lost laptop triggers both.